**Why a host's MCP allowlist applies despite the lock**

An administrator who turns on `allowManagedMcpServersOnly` without supplying a list may see Claude Code enforce the MCP server allowlist of the launching app instead. The lock enforces the list that wins as the managed value, and with no admin list available, the one in parent settings (the host-supplied settings) wins. In versions before Claude Code v2.1.223, either key in any admin source blocked the host's list. The remedy is to go to the highest-priority admin source and, next to the lock, define `allowedMcpServers`.